When an individual asks an organization to act on their personal data, four things happen at intake: the team works out what kind of request it is, determines which regulations apply, confirms who the requester is, and records the request in a log. That sequence for receiving data subject requests comes from the compliance-check skill in Anthropic's Legal Productivity Plugin, whose file is legal/skills/compliance-check/SKILL.md in the GitHub repository anthropics/knowledge-work-plugins.